"It works for me, but nobody else can get in," Aisha tells her manager on the first day of a Claude for Government deployment at a city water utility. She and the other tenant administrator sign in through a link sent by email, while the engineers she invited to try Claude can't sign in at all.

On the Readiness page, at **Settings > Readiness** in the tenant admin portal, the check **Register a domain** is unfinished, which matches the symptom. Until at least one domain is verified, only tenant administrators can sign in, and they do so by emailed link.

The tenant administrator clears this check, with no need to wait on Anthropic. Aisha goes to **Domains** and gets at least one domain verified. She then looks over the rest of the Readiness list for anything else that blocks her engineers.